**Copy drafting in the canva-creator skill**

The canva-creator skill, part of Anthropic's small-business plugin in the anthropics/knowledge-work-plugins GitHub repository, turns an approved content brief into a campaign laid out as a posting calendar. Stage 4 is where Claude writes the words. A social row (Instagram, Facebook, X or LinkedIn) receives a caption, and an email row receives a full email. Both are presented inline, directly below the row they belong to.

Caption length follows the channel. Instagram captions run to at most 2,200 characters, Facebook has a recommended ceiling of 500, and X allows 280. Each caption has the same order: a hook, one product benefit, a call to action (CTA), then 3-5 hashtags rather than 30. The voice matches the tone markers in the brief, so a brief that says "casual and friendly" should not produce corporate copy. The skill tells Claude to open with the value and to leave out filler such as "Exciting news!" or "We're thrilled to announce."

For emails, the skill has Claude write everything, with no Canva involved. The subject is specific, free of clickbait and no longer than 50 characters. The preheader complements the subject without repeating it and stays within 90 characters. The body is 100-250 words of plain prose: an opening line that earns the read, 1-2 paragraphs of substance, a single clear CTA and a sign-off.

The stage ends at Checkpoint 3, where the owner is asked: "Any captions or emails to rewrite? Flag the date and what to change." Revisions continue until the owner approves.